Halfway through assigning per-user settings for the Claude Office add-in, a contractor helping a small wealth advisory firm gets errors. One account returns 404. On a second machine, every attempt returns 403. He needs to know whether these share a cause.

They don't. The `update-user-attrs` command of the `claude-for-msft-365-install` plugin writes extension attributes (per-user config fields on Entra accounts) by sending a PATCH to `https://graph.microsoft.com/v1.0/users/<upn>` through `az rest`, and it explains both codes.

A 404 means the UPN is wrong, so he should correct that user's UPN in his command or in the first column of `users.csv` and try again. A 403 concerns the person doing the writing: the `az login` session lacks the `User.ReadWrite.All` permission. To resolve it, he needs to re-consent or use an admin account.